A data journalist's script lets Claude read long council reports in a browser. Whole documents end up in the conversation, and the helpful notes she returns when switching tabs seem to vanish.

Both effects follow from how results work in the beta browser toolset (`browser_toolset_20260801`) of the Anthropic Python SDK. Each member tool's signature in the base class, `BetaAbstractBrowserToolset20260801`, gives its return type. A returned string is text for the model, and an action such as a click should return at most one line.

The SDK sends the text of a reading member such as `get_page_text` uncut, so her driver has to bound its length itself. What `new_tab`, `switch_tab` and `list_tabs` return is not shown to the model. It reads the `browser_state` block instead, so tab titles and URLs belong in the report that her driver's `_browser_state(context)` method returns.